When a customer asks their platform for the access record covering safety data kept in a bucket, the answer on Claude Platform is that none currently exists, which means the customer's Sealed Safety Data has no Access Transparency record. The records that do exist don't reach Enterprise Frontier Safeguards (EFS) customers directly either. They go to the platform, which finds them in its Compliance API Activity Feed.